A craft brewery's stock assistant on Claude Haiku 4.5 reasons, checks inventory with a tool and replies. The brewer then asks another question. The app resends everything, and the developer wonders whether the old reasoning is being paid for again.

It isn't. Claude Haiku 4.5 keeps thinking blocks only for the turn in progress by default, and strips earlier ones as soon as a user message arrives that isn't a tool result:

```text
As sent:      [thinking 1] [tool_use] / [tool_result] / [thinking 2] [text] / [new user text]
As processed: [tool_use] / [tool_result] / [text] / [new user text]
```

Stripped earlier-turn thinking uses none of the context window, adds nothing toward `max_tokens` and isn't billed. A tool result alone doesn't trigger the strip. The side effect is on prompt caching, which misses from the first removed block.